`failIfUnavailable` has a different default behavior in the two Agent SDK languages. In the TypeScript SDK it defaults to `true`. In the Python Agent SDK, when an enabled sandbox fails its startup check, commands by default run unsandboxed, with a warning written to stderr. Python code that should stop in that situation has to set the key explicitly in its sandbox settings.

```python
sandbox_settings = {
    "enabled": True,
    "failIfUnavailable": True,
}
```